A data analyst at a publishing firm is loading Claude spending figures into a spreadsheet. Each line has a number, but he needs to know what that number is a slice of before he can label his columns.

In the Claude API's beta organization analytics cost endpoint, `GET /v1/organizations/analytics/cost`, that information lives in the `BetaAnalyticsCostGroup` object. It holds the dimension values that one cost row is broken out by. Among those values are `cost_type` and `token_type`.

The endpoint, named "Get Cost By Dimension", returns USD cost across a date range split by dimension, so a row only makes sense alongside the values that define it. The analyst therefore reads `BetaAnalyticsCostGroup` for each row and uses `cost_type` and `token_type` as labels, which tells him which category the row's spending belongs to.